Before launching an event-export job, an engineer on a hotel-booking assistant wants proof that recording has really begun. Her current plan is to trigger some action and wait to see whether it shows up. Her Claude Console organization is linked to a Claude Enterprise parent and has accepted the Enterprise Frontier Safeguards and Enterprise Data Controls terms.

Claude Platform offers two direct checks that the Compliance API is on. The visual one is the **Compliance** page in the Claude Console, at `platform.claude.com/data-controls/compliance`. There the **Compliance API** toggle appears locked in the on position.

The scriptable one suits a startup check in her job. She calls the Admin API's Get Compliance Settings endpoint with the Console Admin API key she created after the terms were accepted, then reads `state.type` in the response. The value `enabled` confirms that the Compliance API is on.